Lena, a backend developer, needs the content of one particular version of an Artifact. Her download helper expects a header giving the total size, so she checks how the response will arrive.

She uses Download Code Artifact Version Content, an endpoint in the Code section of Anthropic's Compliance API. The path takes two identifiers, one for the Artifact and one for the version:

```
GET /v1/compliance/apps/code/artifacts/{artifact_id}/versions/{version_id}
```

The endpoint streams the content of that one version as the response body, in chunks with no `Content-Length`. Because that header is absent, Lena's helper cannot learn the size from it in advance. She changes the helper to read chunks as they arrive until the stream ends. For an Artifact's current content, the Compliance API has a separate endpoint, Download Code Artifact Content.